**Q: New to this. Which files do I need to describe my own agent in the openshell-policy quickstart, and what do I run afterwards?**

In the openshell-policy quickstart of anthropics/claude-quickstarts, each kind of agent gets a profile made of three files. `policy/profiles/<name>/ceiling.yaml` is the ceiling, the most network access its sessions may ever hold. `task.md` has one paragraph on what the agent does, and the Claude reviewer reads it. `policy.yaml`, the starting policy, begins empty:

```yaml
network_policies: {}
```

After every edit, sign the profile and then check it:

```sh
make sign PROFILE=<name> KEY=<file> SIGNER=<you@corp>
make check
```

`make check` verifies each signature and proves each profile's grants inside its ceiling.